**When a new model comes out I just compare the public benchmark scores. Isn't that enough to know whether it will help with my research?**

It isn't, because public scores say little about your particular work. Claude Academy's beta course "AI Fluency for Scientists" recommends building a small benchmark of your own, with five items based on tasks you care about. That gives you a repeatable measure of whether AI is getting better at those tasks. New models are released often, and with a personal benchmark ready you can tell within minutes whether the latest one is better at your work. The course also has you decide in advance what you will do once it is.